**Naming the workspace for an AWS agent update**

Nothing in the address `https://aws-external-anthropic.$AWS_REGION.api.aws/v1/agents/$AGENT_ID` identifies a workspace; it holds a region and an agent ID. When a Managed Agents agent (beta) is modified with Update Agent on Claude Platform on AWS, the workspace ID is sent as a request header instead, taken from the variable `$ANTHROPIC_AWS_WORKSPACE_ID`:

```bash
-H "anthropic-workspace-id: $ANTHROPIC_AWS_WORKSPACE_ID"
```

The header that does this job is called `anthropic-workspace-id`.